`workspace_id` and `scope` are two fields on Claude Platform that can be compared with the `anthropic-workspace-id` header of a Claude API response. The first appears in Usage and Cost Analytics API rows. The second appears on Developer API keys in the Admin API and holds the ID of the workspace that a key is scoped to. For the default workspace, each field carries that workspace's own `wrkspc_` ID, the same one the header reports.